**Users' own MCP servers load again in Claude Desktop Code sessions**

If Code sessions in Claude Desktop resume loading the MCP servers that users defined in Claude Code's own configuration, an administrator may have just taken away the organization's final managed server. A typical occasion is moving that server into a plugin so that it can run on the host in SSH remote sessions. The trigger is the removal of the last server from the `managedMcpServers` setting.